The infringement-triage skill in the ip-legal plugin of Anthropic's claude-for-legal repository covers fair use among the factors it walks through in copyright mode, but it does not decide fair use as a matter of law. The skill gives its reason directly: "Fair use is fact-intensive and reserved for the attorney and, ultimately, the court."